The `anthropic_beta_telemetry_destination` resource in the Anthropic Terraform provider, which manages an OpenTelemetry destination, requires two arguments: `endpoint_url` and `workspaces`. A minimal configuration, using an example URL, looks like this:

```terraform
resource "anthropic_beta_telemetry_destination" "example_beta_telemetry_destination" {
  endpoint_url = "https://gateway.example.com"
  workspaces   = { all = {} }
}
```

Five further arguments are optional: `betas`, `display_name`, `headers_wo`, `headers_wo_version` and `traces`. The `display_name` is a human-readable name of 1 to 255 characters. If `traces` is left out, every trace setting takes its default.